**Parsing a Managed Agents event stream without an SDK**

A client that reads the raw server-sent events (SSE) stream of a session in the Claude Managed Agents beta (`managed-agents-2026-04-01`) needs to know what kind of event arrived and which event it was. The kind appears twice: on the `event:` line and as `type` in the JSON on the `data:` line. That JSON also holds the event's identifier in `id`, prefixed `sevt_`, along with `processed_at`. One message from `/v1/sessions/$SESSION_ID/events/stream` reads:

```
event: session.status_running
data: {"type":"session.status_running","id":"sevt_...","processed_at":"..."}
```